**A membership script that needs the right credential**

A cruise line's crew roster changes every season, and its shore staff use claude.ai under Claude Enterprise. A developer wants a program to handle the organization's upkeep, and the only Claude credential she knows is the Developer API key that her itinerary chatbot uses to call Claude.

Managing a Claude Enterprise organization from code takes an Enterprise Admin API key. This key manages the organization through the APIs that its scopes cover, so she lists the jobs first and matches the scopes to them.

For members and groups, the relevant API is the Admin API, described on the User management page. The Compliance API has a different purpose: it reads records for audits. A roster script should be built on the first, with a key whose scopes cover it.